The Spend Limits API is the right choice when the goal is a spend limit on each member of an organization. Project tags, the Claude Enterprise beta feature, are meant for a different task: they label claude.ai projects with codes such as `cost_code` set to `CC-4410`, so that reports can group usage and cost by those codes. Choose the Spend Limits API over project tags whenever per-member limits are what you need.